Total sales at a consumer goods company looked ordinary this quarter, but a retail-sector analyst suspects that a strong region is hiding a weak one. Step 6 of the workflow in the earnings-analysis skill, shipped in the earnings-reviewer plugin of Anthropic's financial-services repository, breaks the total apart along four lines. Performance is analyzed by business segment if the company has more than one, by geography (North America, Europe, China and so on), by product category, and by channel, meaning retail, wholesale or e-commerce.

Across those cuts, the step identifies what outperformed expectations, what underperformed, how the trends compare with prior quarters, and what management said about the outlook for each area. If one geography beat while another lagged, this breakdown is where the analyst would see it, next to management's commentary on both.